**How far into a customer's EFS bucket does the platform's role reach?**

One path only. A customer who owns the storage for Enterprise Frontier Safeguards (EFS) on Amazon Bedrock has to give the platform serving Claude enough access to save that bucket on the customer's project. For the KMS key, the platform's AWS role receives `kms:GenerateDataKey` and `kms:Decrypt`. For S3, it may read and write objects with `s3:GetObject` and `s3:PutObject`, but the customer limits both actions to `amazon-bedrock-retention-storage-validation/*`.